Two colleagues at a drone-photography studio disagree about AWS permissions for hooking their S3 bucket to a shot-list assistant. One wants a ready-made policy, and the other wants to write every line.

Either works for setting up Enterprise Frontier Safeguards, in beta on Claude Platform on AWS. The IAM principal that signs in needs permission to set up storage, and `AnthropicFullAccess` already contains it. A hand-written policy must allow ten `aws-external-anthropic` actions on `Resource: "*"`:

- Storage: `RegisterAccountExternalStorage`, `ActivateAccountExternalStorage`, `GetAccountExternalStorage`, `ListAccountExternalStorages`, `UpdateAccountExternalStorage`, `DeregisterAccountExternalStorage`
- Programs: `GetAccountPrograms`
- Workspace policy: `GetAccountWorkspacePolicy`, `UpdateAccountWorkspacePolicy`
- Compliance: `UpdateComplianceSettings`

All ten belong in the policy whether or not the "IAM actions for Claude Platform on AWS" page mentions them. A custom policy also needs console, workspace, key and AWS STS actions beyond these.